Field engineers use Gabriel's app over unreliable connections. When the link to a still-running session drops and returns, the app can't tell which background jobs finished during the gap, and he had planned to start a throwaway task just to provoke an update.

The TypeScript Agent SDK makes that trick unnecessary. When a host sends a repeated `initialize` control request to a running session, for example by calling `reinitialize()` after a transport gap, Claude Code follows the response with a `background_tasks_changed` message (`SDKBackgroundTasksChangedMessage`). It is a snapshot of the current live task set, and it is sent even when that set is empty. Gabriel's app replaces its cached list with the `tasks` array and knows what is running without waiting for the next membership change.

Version matters here. Before Agent SDK v0.3.239, Claude Code sent no snapshot after a repeated `initialize`, so Gabriel needs v0.3.239 or later.